**I was looking at the Ngrok Agent Skills plugin for Claude and I assumed it's just one skill for opening a tunnel to localhost. Is that all it has?**

No, the tunnel skill is one of six. The Ngrok Agent Skills plugin in the Claude marketplace includes `expose-localhost`, `ngrok-engine`, `ngrok-setup`, `ngrok-surfaces`, `provision-sandbox-access` and `receive-webhooks`. The one you have in mind is `expose-localhost`, which puts a local service on the public internet. Of the others, `ngrok-engine` is a reference for ngrok's traffic model, `ngrok-setup` handles authentication, `ngrok-surfaces` covers applying an endpoint and Traffic Policy on the surface you work in, `provision-sandbox-access` gives each workload its own isolated endpoint, and `receive-webhooks` verifies and delivers inbound webhooks.